`slack_workspaces.list()` in the Python SDK lists the Slack workspaces connected to Claude Tag (Claude as a teammate in Slack). It belongs to the Claude Tag API, a beta for Claude Enterprise organizations. Iterating over the result fetches more pages automatically, and the client reads the key from `ANTHROPIC_API_KEY`.

```python
client = anthropic.Anthropic()

workspaces = client.beta.organization.claude_tag.slack_workspaces.list()

for workspace in workspaces:
    print(f"{workspace.id}: {workspace.slack.workspace_id}")
```

Each object has type `slack_workspace`, an API `id` such as `slws_011CZkZnWa7xPc3uJfZe5LgT`, and Slack's own ID, such as `T01ABCD2EFG`, in `slack.workspace_id`.